**Q: I'm new to all this and keep calling Claude.ai "the MCP client." A coworker said that's not quite right. What's the difference?**

Your coworker is right. In the Model Context Protocol (MCP), Claude.ai is an example of a *host*, and so is an IDE. The host is the application that users interact with. It manages the overall user experience and coordinates multiple MCP clients.

*Clients* sit at the protocol level. They are the components that enable the connections to MCP servers, and the host instantiates them, with each client communicating directly with one server. When you work in Claude.ai or an IDE that is connected to several MCP servers, you are using one host, and that host is coordinating several clients on your behalf.